Only one pattern makes a checkpoint signature failure on the beta Access Transparency transparency log a matter of outdated software. The checkpoint bears the hash of the ECDSA key published as signing that day (either old or new on a planned rotation's switch date), while your verifier names a different ECDSA key as trusted. Installing the release with the signing key resolves it. All other patterns are security findings, including a hash missing from the published fingerprints. The comparison uses the 8-hex-digit hashes `axt-verify` prints for each served signature and for the trusted key that failed.